**Why old Cowork tasks can remain on a computer**

Local Cowork tasks stay put on a computer that is offline or where nobody opens Claude Desktop. They also remain after the member who owns them signs out, and for as long as that member stays switched to another organization. An unreadable retention setting has the same effect. Each case removes a condition that Claude Desktop needs for its deletion check, which under a Claude Enterprise organization's HIPAA configuration happens after startup and then every six hours while the app is open. That check compares each task's inactivity with `cleanupPeriodDays`.